Before committing to build a healthcare startup on Claude, a first-time founder wants to see such a system running. Slides describing it won't settle the matter for him, and he also wants to hear questions put to the people who built it.

The Anthropic webinar "From 0 to 1: How Zingage Built AI-Powered Home Care on Claude," available on demand, has both. It includes live demonstrations of Claude automating scheduling, intake, billing, compliance, and crisis management in real time, using solutions built by Zingage, a platform serving home care agencies. It also gives practical lessons under the heading "Scaling agentic AI in HCLS," aimed at founders and operators building on Claude in healthcare. The Q&A comes from both Zingage and Anthropic's Applied AI team, so he hears from the customer and from Anthropic.